**Q: If I commit a key to our repo's `.claude/settings.json`, can I stop developers' own permission rules from applying in Claude Code?**

The project file is the wrong place for it. The key you're after is `allowManagedPermissionRulesOnly`, which limits which permission rules from developers' settings apply. Its scope is `Managed`, so it goes only in managed settings, the ones your organization deploys.

That rules out the project file `.claude/settings.json`, the local file `.claude/settings.local.json`, and the user file `~/.claude/settings.json`. To put this limit in place for Claude Code, have the person responsible for your organization's managed settings add `allowManagedPermissionRulesOnly` there.